**Q: I'm used to numbered footnotes from academic papers. For which kinds of statements does Anthropic's asset-comps guide want clickable links in the text instead?**

The asset-comps writing style guide in the anthropics/life-sciences repository prefers inline markdown links, written as `[descriptive claim text](source_url)`, for four kinds of content. The first is quantitative data that readers may want to verify immediately. The second is clinical trial results and endpoints. The third is regulatory approvals and their dates. The fourth is competitive claims about stage, timing or efficacy. Numbered references such as [1] and [2] still exist in the guide, but they are permitted only in a few specific situations, such as citing multiple sources for a single claim.